**Can every self-hosted server run risk detection?**

*We operate two self-hosted Claude Managed Agents servers. I'm writing a rollout plan and assumed that if the feature exists, both get it.*

No, some self-hosted Claude Managed Agents servers can't run risk detection. That feature has Claude review your agents' sessions every day, alerts you to high-risk behavior, and can pause risky agents automatically, but self-hosting alone doesn't guarantee that a given server supports it.

Check the risk detection availability details for each of your two servers before the plan depends on daily reviews, email alerts, or automatic pause. Confirming it on one server doesn't settle the question for the other.